**Q: I've always understood that you climb Claude API tiers by putting money in. How much should I deposit to reach the next one? I'd rather pay now than get held back by rate limits later.**

Paying won't do it. No deposit or purchase moves a Claude API customer up to a higher usage tier. Anthropic assigns tiers automatically, so no amount of money you put in acts as the trigger.

If what you actually want is higher rate limits, there are two routes. You can submit a request in the Claude Console, which becomes an option once your usage reaches at least 50% of your current limits. For custom limits or committed capacity, contact Anthropic's sales team.